A postdoc in marine ecology has thirty possible funders in a spreadsheet and keeps re-sorting it. Sorting by award size buries the long odds, and sorting by deadline hides how much work each application takes. She has time to write only a few.

Claude Academy's use case "Work through grant options in chat," built for Claude.ai, addresses this kind of decision, where no single sort order shows the full picture. Each sort surfaces one dimension and hides the rest, so Claude plots every funder in one view covering odds, award, deadline and effort. She asks in an ordinary Claude.ai chat, then works through the result with Claude: filtering, testing scenarios and asking for a prioritization until a shortlist takes shape. The exercise is listed at about 15 minutes.